# Briefing: The SMS Tag of the Zoom Phone API

**Subject.** Seven operations appear under the SMS tag in the Zoom Phone endpoint inventory, `skills/rest-api/references/phone.md`, which ships with the partner-built Zoom plugin in anthropics/knowledge-work-plugins. A tag is the inventory's grouping of related endpoints. The paths sit under the base URL `https://api.zoom.us/v2`.

**One write, six reads.** Sending a message is done with `POST /phone/sms/messages`, whose operation ID is `postSmsMessage`. Every other operation under the tag uses `GET`, and each of those paths goes through SMS sessions.

**Account-level reads.** Four endpoints begin with `/phone/sms/sessions`:

- The account's SMS sessions come from `GET /phone/sms/sessions` (`accountSmsSession`).
- One session's details come from `GET /phone/sms/sessions/{sessionId}` (`smsSessionDetails`).
- A single message comes from `GET /phone/sms/sessions/{sessionId}/messages/{messageId}` (`smsByMessageId`), a path that needs both the session ID and the message ID.
- Syncing SMS by session ID uses `GET /phone/sms/sessions/{sessionId}/sync` (`smsSessionSync`).

**User-level reads.** Two endpoints are scoped to one user through `{userId}`. `GET /phone/users/{userId}/sms/sessions` gets that user's SMS sessions under the operation ID `userSmsSession`. `GET /phone/users/{userId}/sms/sessions/sync` lists the user's sessions in descending order under the operation ID `GetSmsSessions`.

**Before building.** The inventory describes itself as a tool for endpoint discovery. It notes that scopes are defined per operation and are frequently granular, and that the exact scopes should be checked on the Zoom API Hub operation page.